Someone who has written JSON outputs requests in cURL knows the Claude API field `output_config.format`, and meets a different name in Python. With Anthropic's Python SDK, the Pydantic model's schema is transformed and sent in that API field, the response is validated, and the parsed model is returned in `parsed_output`. The argument of `client.messages.parse()` that receives the Pydantic model is called `output_format`.

```python
from pydantic import BaseModel
# ...


class ContactInfo(BaseModel):
    name: str


client = Anthropic()

response = client.messages.parse(
    model="claude-opus-5-6",
    max_tokens=1024,
    messages=[{"role": "user", "content": "Who wrote this? Regards, John Smith"}],
    output_format=ContactInfo,
)
```